**`Permission 'UNKNOWN' denied` and other Google Cloud 403s**

`Permission 'UNKNOWN' denied` in a 403 from Claude Models on Google Cloud (Anthropic managed) means Google Cloud does not offer the route you called. Granting an IAM role won't help, so inspect the request's path. On this platform Google Cloud vets every request before passing it to Anthropic, which gives two more things to verify for a 403: whether your project has `claude.googleapis.com` enabled, and whether the caller's IAM role permits the request.